**Which Python packages do the pptx skill's helper scripts need?**

Four pip packages appear among the dependencies of the pptx skill in Anthropic's anthropics/skills repository: `python-pptx`, `Pillow`, `defusedxml` and `lxml`. The skill ties them as a group to its slide_text, thumbnail, clean and validate scripts.

Each of those scripts has its own job. `scripts/slide_text.py` extracts every slide's content as markdown, and `scripts/thumbnail.py` builds a labeled grid of every slide. `scripts/clean.py` deletes slides, media and rels that are no longer referenced, while `scripts/office/validate.py` runs schema, relationship, content-type, chart and slide checks. The skill's other dependencies are listed separately from the pip group: `pptxgenjs` from npm, LibreOffice and `pdftoppm`.